**Self-test: eligibility and approval for EFS platforms on Google Cloud**

Mark each statement about Enterprise Frontier Safeguards (EFS) on Claude models on Google Cloud (Google managed) as true or false. A platform here is a company serving Claude to its own end customers from a Google Cloud project.

1. *With EFS, retained prompts and responses are kept in a Cloud Storage bucket in the platform's own project.*
**True.** The feature is in beta, a stage that Google Cloud labels Preview.

2. *An Anthropic organization created through Google Cloud Marketplace qualifies.*
**False.** It must be a Claude Console organization created as a company and not through the Marketplace.

3. *Owner on the Google Cloud project is the only role needed.*
**False.** The Organization Admin role in the Anthropic organization is also required.

4. *The EFS project can also serve end customers who don't have EFS.*
**False.** The project is only for end customers with EFS and must have no production traffic.

5. *A Business Associate Agreement (BAA) with the cloud provider makes it acceptable to send protected health information (PHI) through EFS.*
**False.** EFS is not to be used for traffic containing PHI, with or without that agreement.

6. *A BAA with Anthropic affects availability.*
**True.** EFS is not currently available on this platform for an organization whose company has one.

7. *A platform using VPC Service Controls should simply proceed.*
**False.** It should talk to its Anthropic account team first, and the same goes for domain-restricted sharing.

8. *The approval request identifies calling projects by number.*
**True.** It also gives the organization's name and says whether the platform will use its own encryption key. This command returns a number:

```bash
gcloud projects describe PROJECT_ID --format='value(projectNumber)'
```

The request is made after the projects are linked, and the platform accepts the EFS terms for customer use when the account team asks.